Version IDs, which begin with `skver_`, identify Agent Skill versions in Claude Skills API URLs when a request omits the `skills-2025-10-02` beta header. They take the place of the epoch-microsecond strings that the beta uses in URLs. IDs captured under the beta that have the `skill_version_` prefix are still accepted as input without the header.